A client or household name is all that an advisor must provide to start a portfolio review in Anthropic's Claude for Financial Advisors plugin. Everything else can be left out: the choice between analysis only and a full rebalance prep, the list of accounts to cover, and the model portfolio or investment policy statement (IPS) targets where those are not already on file. These input rules belong to the plugin's `portfolio-rebalance-review` skill.